**What makes a deployment reliable**

Reliability in a deployment rests on several practices together. Testing covers thorough staging and load testing. Failures are addressed with retry logic and with error handling and logging. The release follows a gradual rollout, backed by documentation and training, and monitoring and alerting complete the set. These seven recommendations for a reliable deployment come from an evaluation answer in the Claude Cookbook's retrieval augmented generation (RAG) guide, published July 2, 2024.